**Q: Can you walk me through what collecting credentials with MCP URL mode elicitation looks like from start to finish?**

URL mode elicitation lets a Model Context Protocol (MCP) server send a user to an external URL. The 2026-07-28 specification gives a non-normative example pattern for sensitive data:

1. The server directs the user to a secure web page served over HTTPS.
2. That page shows a branded form on a domain the user trusts.
3. The user types the credentials directly into the form.
4. The server stores them securely, bound to the user's identity.
5. Later MCP requests use the stored credentials for API access.

Adapt the pattern to your requirements while maintaining security best practices. URL mode arrived in the `2025-11-25` version, and its design may change in future protocol revisions.